**Self-test: true or false on Claude Platform on AWS**

Decide on each statement before reading its answer. Claude Platform on AWS is the offering that exposes the Claude API through an AWS account.

**1. "The invoice comes from AWS, so AWS is the only company that processes the prompts."**
False. Anthropic runs Claude Platform on AWS and acts as the data processor for inference inputs and outputs, while AWS processes billing and identity metadata. An organization that must have AWS as its sole data processor should use Claude in Amazon Bedrock (`bedrock-mantle`), where AWS operates the inference stack.

**2. "The route into the Claude Console starts at the AWS Console."**
True. The Claude Console is Anthropic's web interface at platform.claude.com, and a Claude Platform on AWS customer signs in through the AWS Console.

**3. "Charges appear as a native AWS service, as they do with Bedrock."**
False. AWS remains the invoicing party, but the billing channel is AWS Marketplace. The pricing for Claude Platform on AWS includes Claude Consumption Unit rates, so a cost estimate should start from the published pricing for this offering. Negotiated discounts and AWS Marketplace private offers do not transfer automatically between Bedrock and Claude Platform on AWS.

**4. "A model ID that works today can be left in production forever."**
False. Anthropic retires older Claude models on a regular basis as safer and more capable ones launch. Its list of API deprecations names recommended replacements, which tells a team what to move to.

**5. "New Claude API features usually arrive here without waiting for the Bedrock release schedule."**
True, with limits. Availability is typically same-day with the Claude API, subject to some feature limitations.